**Q: I run a research portfolio and haven't worked at the bench for years. Is the Open Targets connector in Claude only meant for discovery scientists, or is there something in it for me?**

It is meant for both groups. Target discovery scientists are one intended audience, and they use Claude's Open Targets connector to identify novel therapeutic targets. Research directors, team leads, project leads and portfolio managers are another, and for them the connector supports strategic decision-making and portfolio management. In either role, you are using Claude to reach the Open Targets Platform, which scores associations between drug targets and diseases and supports prioritizing those targets.